**Q: How do I stop an MCP task under SEP-1686, and does it halt immediately?**

In Model Context Protocol proposal SEP-1686 (Tasks, created 2025-10-20), you send a `notifications/cancelled` notification for the JSON-RPC request ID of the original task-augmented request. The receiver, the party executing the task, SHOULD immediately move the task to `cancelled` and cease all processing associated with it. Because notifications are asynchronous, the stop may not be instantaneous; receivers SHOULD make a best-effort attempt to halt as quickly as possible. If the task has already reached a terminal status (`completed`, `failed`, `cancelled` or `unknown`), the receiver SHOULD ignore the notification. SEP-1686 is a historical record of the experimental tasks feature in the `2025-11-25` specification, so later protocol changes are not reflected in it.